**I'm new to this, so correct me if I'm wrong: the Common Room plugin starts by pulling my own record to find out where I work?**

That's right. The Common Room plugin in Anthropic's knowledge-work-plugins repository has a reference file, my-company-context.md, that describes how to gather information about the user's own company. Its first step is to fetch Common Room's `Me` object, which includes the user's company name and title. That comes ahead of the four other steps in the list: looking the company up in Common Room as an Organization, searching the web, checking the current conversation, and asking the user.